The turn passes to the application whenever a Claude Managed Agents session needs something that only the client can send, for example a `user.tool_confirmation` or a `user.custom_tool_result`. Breaking out of the stream at that point leaves the agent without its answer. The platform marks this wait by setting `stop_reason.type` to `requires_action` on `session.status_idle`. With a self-hosted sandbox, the same value and no call awaiting a reply mean that the worker failed its work item, which the client should surface rather than wait on endlessly.